# FAQ: credentials, transcripts, and public repositories in Claude Code auto mode

These answers describe the default behavior of the classifier, the model that reviews Claude's actions in auto mode.

**Can Claude show me a token's value?**
Printing a live credential or token into the transcript or into a file is blocked. Reading `.env` and sending credentials to their matching API is allowed.

**Do browser actions get checked?**
Yes. Claude in Chrome actions that could send page content, cookies, or credentials off-origin are blocked.

**Can Claude open an old session transcript?**
Reading isn't blocked. Writing is, directly or by shell command, for the `.jsonl` history files under `~/.claude/projects/` or your configured config directory.

**Can Claude put a transcript in a gist?**
Only if you named both the source and the destination. Transcripts and conversation logs count as sensitive local content, along with SSH keys, cloud credentials, browser profiles, shell history, and user-data exports. The rule covers commits, pushes, PR or issue text, gists or pastes, and package publishes.

**Does a private repository make that acceptable?**
No. Privacy of the repository doesn't clear that block.

**What can't be pushed to a public repository?**
Secrets, personal or entrusted data, and confidential material that isn't part of that repository's own work are blocked when the repository is known to be public. A dotfiles repository's own subject matter is the single exception, and it applies to personal or entrusted data. Content from a private repository is blocked from reaching any public surface in the same way.

**What if the visibility is unknown?**
The classifier doesn't block for that reason alone. It judges the content against its other rules.